# Filling in a change request for an MCP tunnel upgrade on Docker Compose

This sample change request covers a Claude Enterprise MCP tunnel whose traffic passes through a forward proxy. A note on why the field matters follows each entry.

**Reason:** *The tunnel needs a later release.* A tunnel is migrated when it isn't on a supported release or when it needs a later one.

**Starting point:** *Read from the tunnel's page in Organization settings > Tunnels: Connect tokens section present, no Beta badge, no Beta token.* These signs mean release 3.0.0 or later. The field is required because steps for another starting point can cut the tunnel off.

**Install name and location:** *`tools-tunnel`, run from its deployment directory.* Unless a step says otherwise, Compose commands run in the install's deployment directory, and a name other than `mcp-tunnel` replaces that default everywhere, linked pages included.

**Gate:** *No edits until verification passes.* Files such as `.env` stay unchanged until the chart, the `tunnel-gateway` image and the `tunnel-client` image all verify. Deployment then goes by those digests.

**Registry:** *Private.* The verified release is copied to the private registry.

**Custom images:** *Both images had the forward proxy's CA added.* Images customized this way are rebuilt on the new release, and their new digests are pinned.

**`.env` changes:** *`PROXY_IMAGE` and `TUNNEL_CLIENT_IMAGE` keep the pinned rebuilds.* Had either image not been customized, its variable would be set to the new release's digest.